**Q: We keep a small server alive purely to kick off Claude Managed Agents sessions on a timer. I assumed that was the only way to do recurring runs. Is it?**

It stopped being the only way on June 9, 2026, when Claude Managed Agents gained scheduled deployments. A scheduled deployment runs sessions on a cron schedule, so you no longer have to manage a scheduler of your own. The timing job that your server performs is what this feature covers. To notice problems without polling, use webhooks: on June 30, 2026, Managed Agents webhooks were extended to the deployment run lifecycle, which includes a failed scheduled run.